**PreToolUse hooks in Claude Code**

A PreToolUse hook is one of Claude Code's hooks, which are custom shell commands you register to evaluate permissions at runtime. It runs before the permission prompt appears. Its output can do one of three things with the tool call Claude wants to make: deny it, force a prompt so that you decide, or skip the prompt and let the call proceed. One tool is exempt: calls to `EndConversation` skip PreToolUse hooks.